# Questions about Claude Tag's Google Cloud identity values

**Does Claude Tag need a service account key to call Google Cloud?**
No key is stored in Claude. Claude trades a short-lived identity token at your workload identity pool and calls Google Cloud APIs with what it gets back. The token identifies your organization and the requesting agent, meaning Claude's identity in one Slack channel. The pool's attribute condition determines which tokens are accepted.

**Which kind of pool works, and where does it go?**
It must be a workload identity pool, because workforce identity pools aren't supported. The pool and its provider can sit in any Google Cloud project, including one that doesn't own the resources. You also grant IAM roles on the resources Claude will use, and you should know the API hosts it will call, such as `storage.googleapis.com`.

**Where do the provider's values come from?**
In **Cloud roles** on the **Federated agent access** page, **Connect a Google Cloud identity** opens the **Set the workload identity provider to accept these values** card. Copy **Issuer** and **Subject prefix**, then click **Cancel**, since the identity is connected after the Google Cloud setup.

**What do those two rows contain?**
The issuer is `https://identity.anthropic.com/agents`. The prefix is `wimse://identity.anthropic.com/org/<your organization ID>/agent/`, and each token's subject adds one agent's ID to it.

**What are the card's other rows for?**
**Tenant ID for tokens** is your organization ID, the same value that the token's `tenant` claim carries. **Attribute condition** holds the prefix form of the condition, which admits all of your organization's agents. **JWKS URL** isn't needed, as Google reads the keys from the issuer.